If Claude changes your file in VS Code without pausing for approval, that is expected on v2.1.283 and later of the Claude Code extension. Wanting to sign off on every edit first means changing the conversation to Manual mode. The setting responsible for the unprompted edits is auto mode, which is where conversations begin by default on those versions.